`KeyMetadata.Arn` is the output field to copy after creating a key for Claude customer-managed encryption keys (CMEK) with the AWS CLI. It holds the key's ARN, which the person adding the key in Claude needs. The command that produces it reads the policy saved as `key-policy.json`, with `<REGION>` replaced by the key's region:

```bash
aws kms create-key \
  --region <REGION> \
  --description "Anthropic CMEK" \
  --key-usage ENCRYPT_DECRYPT \
  --policy file://key-policy.json
```